Halfway through a long job, the agent in a genealogy app starts tracing the wrong family branch. The user can tell, but the developer's only remedy so far has been to wait for the run to end and start over with a clearer request.

The session event stream in Claude Managed Agents (beta) is the fit. Through it, an application sends events, streams responses, and interrupts or redirects a session while it runs. Streaming lets the user notice the wrong turn early, and an interrupt or redirect lets the app correct course without waiting. In the Python SDK, events go to a session through `client.beta.sessions.events.send`, which takes the session ID and an `events` list.

Interrupts have a consequence for apps that run custom tools. A call can close before the application has run it, such as after an interrupt, and the application should skip that call.